A firmware review service for drone makers depends on Claude Opus 4.8 through the Claude API. A new manufacturer asks to choose who holds its safety data, and the lead engineer fears that an older Opus version rules this out.

It does not. Enterprise Frontier Safeguards (EFS), which keeps an eligible customer's safety data in a bucket held by the vendor or that customer, supports seven Opus models for customer traffic: Claude Opus 5.6, 5.5, 5, 4.8, 4.7, 4.6 and 4.5. That list applies to the Claude API and to Claude Models on Google Cloud (Anthropic managed), in beta on the Messages API.

The platform is the thing to watch. Neither Amazon Bedrock (bedrock-runtime) nor Claude Models on Google Cloud (Google managed) lists any Opus model for EFS. The service can stay on Opus 4.8 where it is and ask Anthropic for approval to offer EFS.